**Turning thinking off in a request that manages context**

Switching a Claude API request to `{"type": "disabled"}` can produce a 400 error from a field other than `thinking`. The error arises when `context_management` still asks for thinking block clearing, which is rejected with thinking off. A summary call made for compaction takes whatever `thinking` the request specifies and runs inside the `max_tokens` limit. That applies to both `compaction` and a `compact_20260112` edit.